**A go-between for sandboxes and the internet**

A market-research firm's agent runs scripts that fetch data from a few supplier sites. The developer has begun writing a small forwarding service to sit between the agent's sandboxes and the outside world.

Self-hosted Claude Managed Agents, where you run the server and sandboxes, has a component for that position: the egress gateway, an optional proxy between your sandboxes and the internet. If you run it, it connects to the hosts that you list for it, such as the supplier sites.

The server listens for the gateway on a separate port from API requests. That listener is off by default and opens only if you turn it on. Its default address is port 8410 on every interface, unlike the API listener's `127.0.0.1:8400`. It asks for the gateway's key. Only the gateway should be able to reach that port.